**After Terraform finishes, two tasks remain**

Running the Terraform commands again, with a second module block and output added to `main.tf` under new names, is the middle of the job. The new bucket still needs its notifications set up, and someone signed in as an admin has to save it. None of this starts before the old bucket's Safety Cases (possible misuse found by automated review) have closed, and the old bucket stays working until expiry. Together these steps replace an Enterprise Frontier Safeguards (EFS, beta) bucket on Google Cloud.